A support engineer at a logistics firm, Tomasz, has the ID of one agent run that a dispatcher complained about. He wants to look at it, possibly change it, and remove it if it turns out to be a leftover test.

All three actions go to the same address in the beta Sessions API on the Claude platform. A single session lives at `/v1/sessions/{session_id}`, and the HTTP method picks the operation:

```
GET    /v1/sessions/{session_id}
POST   /v1/sessions/{session_id}
DELETE /v1/sessions/{session_id}
```

`GET` is Get Session and retrieves it. `POST` is Update Session and changes it. `DELETE` is Delete Session and deletes it. Tomasz substitutes the ID for `{session_id}` and starts with `GET`. The update uses `POST`, the same method that creates a session, but creation goes to `/v1/sessions` with no ID in the path.